**`Glob(path)` permission rules in Claude Code**

`Glob(path)` is a Claude Code permission rule that names the `Glob` tool together with a path. File permission checks use only `Edit` and `Read` rules, so you should replace `Glob(path)` with `Read(path)`. The exception is the `--allowedTools` flag, where Claude Code accepts a `Glob` rule without warning. Elsewhere, such as in a settings file, the path rule draws the warning "is not matched by file permission checks" from v2.1.210 on.